**Q: If I switch Claude Code to acceptEdits, am I handing over the keys? I'd like fewer prompts, but I don't want it running whatever commands it likes.**

The acceptEdits permission mode is narrower than that. File edits go through without a prompt, and that is the part it automates. Claude Code still stops to ask before running shell commands, before making network calls, and before touching anything outside your working directory.

So the trade is that edits to your project's files happen without your sign-off on each one. If you want tighter control than that, stay in default mode. Pressing Shift+Tab cycles through the permission modes.